**Reading one resource of a Managed Agents session**

When an application needs the details of one specific resource in a Managed Agents session, such as a GitHub repository, a file or a memory store, it sends an HTTP GET request that carries the session's ID and the resource's ID in the URL. The route is `/v1/sessions/{session_id}/resources/{resource_id}`. In the Claude API this beta operation is called Get Session Resource.